**What happens when GKE drops `v1alpha1` before a Claude Managed Agents release has moved**

A GKE cluster running Claude Managed Agents self-hosted sandboxes can lose the `v1alpha1` version of the Agent Sandbox API before its operator has upgraded the Helm release to `v1beta1`. Two symptoms follow. First, `kubectl api-versions` shows `v1beta1` as the only Agent Sandbox version. Second, an attempt to run `helm upgrade` on the `cma-sandboxes` chart halts, and its message reads `no matches for kind "SandboxTemplate"`. Moving each release to `v1beta1` before the cluster reaches GKE 1.37.2-gke.1325000, where `v1alpha1` is removed, avoids this state.